**Reaching a shared folder without editing it**

A magazine's copy-editing agent runs on Claude Managed Agents (beta) in a self-hosted sandbox environment with a Python SDK worker. The house style guides live in `/srv/style`, outside the folder where the agent works. The developer copies them in before every session, and he would rather the agent consult the originals while its editing tools leave them alone.

Two options of `AgentToolContext`, the execution context for tool calls, express this. `allowed_roots` (TypeScript: `allowedRoots`; Go: `AllowedRoots`) lists directories, in addition to the working directory, that the file tools can reach: `read`, `write`, `edit`, `glob` and `grep`. `read_only_roots` (TypeScript: `readOnlyRoots`; Go: `ReadOnlyRoots`) lists directories under which `write` and `edit` refuse paths.

He lists `/srv/style` in `allowed_roots` for access and in `read_only_roots` to refuse changes. These limits apply to the file tools only; `bash` is unconstrained by them.